For months a build engineer has wanted to redesign her company's fragile test pipeline, but late-night pages and status updates consume her week, and AI-assisted colleagues keep sending more changes. Sachin Malhotra, a CI engineer at Anthropic, argued in an August 18, 2026 article that "the only way to keep up with agentic coding is agentic CI." He tied the claim to Anthropic's engineers shipping on average 8x as much code per quarter as they did from 2021 to 2025. His team made Claude Tag its on-call first responder for CI/CD failures. Malhotra said Claude had absorbed the tedious parts of his job, the after-hours disruptions and the incident communications, which let him focus on medium- and long-term architectural changes for system reliability.